Nobody ever wrote a quality test for the wedding-speech helper that two friends launched on the Claude API. They skim a few outputs and move on. Now they have tried a change, the timer shows a shorter wait, and they want to know how to record it.

The `/claude-api latency-optimize` workflow of the claude-api skill has a specific treatment for projects without an eval, meaning a check of whether answer quality held. Changes stay proposals, and their timings carry the label "quality not checked". The faster number can be written down with that label attached, but it cannot be called a win, since a win needs both a measured drop in the wait and an eval showing that quality held on this workload. Until the friends have such an eval, their change remains a proposal.